Before every request to Claude Code, Mei, a graduate student building a data pipeline, copies her project folder to a backup directory in case an edit breaks her scripts.

Checkpoints in Claude Code cover much of that habit. Claude Code snapshots the files Claude edits so they can be restored. When a change goes wrong, Mei presses `Esc` twice to rewind to a previous state, or she asks Claude to undo.

Two limits matter for her setup. Checkpoints only cover file changes, so an action on a remote system, such as a write to her lab's database, can't be rewound this way. A restore also skips symlinked and hard-linked files. Her project links in a shared configuration file through a symlink, and a rewind would leave that file as it is.